An empty segment between passages of text can mark the spot where the model searched, fetched or ran code with a server-side tool. The beta Claude for Foundation Models Swift package, built for the OS 27 betas, keeps a response entry's segments in production order, so an app can draw the activity inline. Each call shows up the moment it is issued; its `outcome` follows once the result comes back within that response. To learn what a segment of the session's transcript represents, ask its entry with `claudeServerToolActivity(for:)`:

```swift
for case .response(let entry) in session.transcript {
  for segment in entry.segments {
    if let activity = entry.claudeServerToolActivity(for: segment) {
      if case .webSearch(let search) = activity.content { print(search.query) }
    }
  }
}
```